For standard backend processing of Zoom meeting events, where medium latency is acceptable and low setup complexity is wanted, the Zoom plugin for Claude points to Webhooks. According to its event-subscription guide, "Retrieve Meeting Details and Subscribe to Events", the order of work is to fetch the meeting with the `zoom-rest-api` skill and then use the `webhooks` skill to filter incoming events. Filtering is part of the chain because the scope of Webhooks is account-level rather than limited to one meeting.